# Four mistaken beliefs about `multiagent_20261001`

The `multiagent_20261001` block configures delegation for an agent in Claude Managed Agents (beta). It has three members: `subagents` (which holds the roster of agents to delegate to), `workflows` (programs that run many agents in phases as background runs) and `advisor` (a model consulted mid-turn). Amazon Bedrock does not take this type.

**"Workflows stay off until I ask for them."** They are on by default. Creating an agent with just `{"type": "multiagent_20261001"}` yields `workflows` enabled, `subagents` enabled and `advisor` disabled. Writing `"workflows": {"type": "enabled"}` anyway is recommended, and keeping them off requires `"workflows": {"type": "disabled"}`.

**"I need a roster before workflows can do anything."** Neither a roster nor an advisor is a prerequisite, and neither one conflicts with workflows. While `workflows.inline_agents` keeps its default of enabled, a workflow can define the agents it needs.

**"A run can use whoever is on the roster."** A run ignores `subagents.predefined_agents`. An agent that you created earlier becomes available to a workflow only when it appears in `workflows: {"type": "enabled", "predefined_agents": [...]}`.

**"The advisor is one more roster entry."** The older `coordinator` type did list an advisor among its `agents`. On `multiagent_20261001`, a `{"type": "advisor"}` entry never goes in `subagents.predefined_agents`. The only place for it is the sibling member `advisor: {"type": "enabled", "model": ...}`, and leaving that member out on create means the agent has no advisor.